**Breaking Claude usage down by user or service account**

Finding who made the requests once took separate account and service account parameters. In the beta Usage and Cost Analytics API, one concept covers both: the actor, the identity behind a request. Group with `group_by[]=actor` or `actor_type`, take the ID from `actor.service_account_id` or `actor.user_id`, and filter with `actor_ids[]` using the tagged IDs you already have. These replace the legacy Usage and Cost API's `account_ids[]`, `service_account_ids[]`, `group_by[]=account_id`, and `group_by[]=service_account_id`. A plural now marks the context window filter too: `context_windows[]` replaces `context_window[]`.